**Does RAINN only use Claude for coding, or do non-engineers use it too?**

Non-engineering staff use it as well. RAINN, the Rape, Abuse & Incest National Network, has adopted Claude across its operations. In a Q&A with Anthropic, CTO William Bondurant said the communications team uses Claude connectors, which link Claude to applications the organization already works in, for "fast-tracking everything from presentations to creative briefs." He gave his own calendar as another example: "I don't schedule my own meetings anymore. Cowork does it." Bondurant's reasoning was that letting Claude help with administrative tasks frees up resources for an organization's core services.